**Troubleshooting: one Claude API call produces several middleware log entries**

*Symptom.* A Python application uses the Anthropic SDK with a logging middleware, a function that the SDK runs before a request is sent and after its response arrives. The application makes one API call, yet the log shows more than one outbound entry for it.

```python
from typing import Any

from anthropic import Anthropic, APIRequest, APIResponse, CallNext


def logging_middleware(request: APIRequest, call_next: CallNext) -> APIResponse[Any]:
    print(f"-> {request.method} {request.url}")
    response = call_next(request)
    print(f"<- {response.status_code}")
    return response


client = Anthropic(middleware=[logging_middleware])
```

*Cause.* Nothing is wrong with the function or its registration. Middleware runs per attempt, not per API call. When the SDK retries a request automatically, the retry goes through every middleware again.

Follow the path with two middleware, A and B. The application calls the SDK once. For each attempt, the request moves from the SDK through A, then B, then the HTTP client, and the response comes back through B and then A to the SDK. Only after the final attempt does the SDK return a result to the application, so the caller sees one result while the middleware has run several times.

*What to do.* Read each outbound line as one attempt. Apply the same reading to a timing middleware, which takes one measurement per attempt. To count or time whole API calls, put that code in the application around the call itself, since the retry loop sits inside the SDK.